**`web_search_20260209` vs `web_search_20260318`: any difference in the options?**

One field differs. The Claude Messages API accepts either value as the `type` of a web search entry in the `tools` array, and in both cases the `name` is `web_search`. They share eight optional fields: `allowed_callers`, `allowed_domains`, `blocked_domains`, `cache_control`, `defer_loading`, `max_uses`, `strict` and `user_location`. Only `web_search_20260318` has `response_inclusion`, which controls how search result blocks appear in the response when a completed `code_execution` call in the same turn consumed them. If you want that setting, choose the later of the two versions:

```json
{
  "type": "web_search_20260318",
  "name": "web_search",
  "max_uses": 3,
  "response_inclusion": "excluded"
}
```